**Q: First test of Claude's browser use tool on Claude Sonnet 5: a one-line prompt, and well over 6,000 input tokens. Did I misconfigure something?**

Probably not, since that matches the expected overhead. Declaring `browser_toolset_20260801` with its default members adds about 6,670 input tokens to a request on Claude Sonnet 5. On the other supported models it adds about 6,610, and about 6,600 works as a round figure for either case.

Those tokens pay for the definitions of the member tools in the toolset and for the tool use system prompt, which the Claude API includes automatically to enable tool use. Your own prompt comes on top of that, as do the screenshots and text results returned once browsing begins. The response `usage` has the exact count.